A brief script that fits in one shot of 4 to 15 seconds is no reason to pick a lesser model, according to the QuickDesign skill from the anthropics/claude-plugins-community repository. The skill treats moving to `seedance-2.0-i2v` in that case as a downgrade and tells Claude to avoid it. Single shots and multi-segment videos are both handled equally well, with what the skill calls strictly more capability, by Seedance 2.0 Reference-to-Video (`seedance-2.0-r2v`).